A one-week lifetime, 604,800 seconds, fits comfortably within what Claude Platform permits for an uploaded file, while a six-month lifetime does not. Allowed expiries run from 1 hour (3,600 seconds) up to 90 days (7,776,000 seconds), measured from the moment of upload and given as a whole number of seconds.

```python
weekly = client.files.upload(
    file=Path("agenda.pdf"),
    expires_in_seconds=604800,
)
```

The Files API parameter that carries this number is `expires_in_seconds`, shown above in the Anthropic Python SDK (version 0.124.0 or later, no beta header).